At a payroll software vendor, the rule for escalation is a condition: a ticket goes to the senior team if the customer cannot pay employees on time. The developer's keyword filter looks for "late" and "blocked". It misses "my staff won't see their wages Friday" and fires on "sorry for the late reply".

This rule depends on semantic understanding, that is, on what a message means. Traditional machine learning approaches often rely on simple pattern matching or on bag-of-words models, which treat text as a collection of words. Claude excels at applying underlying rules when classes are defined by conditions and not by examples, so it is the better choice here. The developer states the escalation condition in a classification prompt and has Claude, through the Claude API, apply it to each ticket.